If webhook subscriptions could be made anonymously, anyone could cancel another tenant's subscription or rotate its secret. The risk exists because the MCP Events Extension (SEP-3415, created 2026-10-05, Final) identifies a webhook subscription by the tuple `(principal, delivery.url, name, arguments)`, and a tuple that other tenants can guess is one they can act on. To keep it from being guessed, the extension makes webhook delivery mode depend on an authenticated principal.